**Which Python SDK methods do I need for working with session events in Claude Managed Agents?**

Three, all under `client.beta.sessions.events`, and each takes the session ID as its first argument. Managed Agents is in beta.

- `stream(session.id)` opens a live stream and is used as a context manager.
- `send(session.id, events=[...])` sends a list of events to the session.
- `list(session.id)` returns the session's event history.

```python
with client.beta.sessions.events.stream(session.id) as stream:
    history = client.beta.sessions.events.list(session.id)
    client.beta.sessions.events.send(
        session.id,
        events=[
            {
                "type": "user.message",
                "content": [{"type": "text", "text": "Continue with the refactor"}],
            },
        ],
    )
```

Keep `stream` first, as above: a stream delivers only events emitted after it opens, so sending earlier risks missing some.